A lag of one to two days is normal when Claude reports your organization's usage, because analytics chat on the Enterprise plan works from data that is refreshed daily instead of live. When numbers look out of date, check the date on the result first, since it marks the latest data available. A gap larger than two days is the point at which to get in touch with Support.